Which credential goes where? A contractor automating Claude Console administration for a car-wash membership app has two runners: her own script, which can send any credential, and a hosted workflow product with a single API key field. Both must delete old OpenTelemetry destinations through the Admin API, and the Console Admin API key fails in both.

That key type can't change OpenTelemetry destinations, set a workspace's External Storage or human review, or send `data_controls` requests, even with **Allow API keys to perform sensitive actions** on.

Her script should use an access token, with the `org:admin` scope for deleting destinations, and `ANTHROPIC_API_KEY` unset so that the SDK doesn't send the key instead. The workflow product should get a personal key or service account key that's scoped to the organization. That route needs the setting on, which also lets a leaked key perform sensitive actions.